Every 25 turns, keep the three newest screenshots and discard the rest: that schedule is a reasonable default for trimming a Claude API computer use history. Working in batches protects the prompt cache, which a turn-by-turn removal would invalidate each time. If the screenshots exceed the stricter width and height limit for requests with more than 20 images, trimming must happen often enough to stay at 20 or fewer. The technique is called pruning, and it should be avoided on models with preserved thinking.